An interactive explorer is the default view for list commands when `ant`, the command-line tool for the Claude API, runs in a terminal. That default applies to `ant beta:sessions:events list` as well, so someone who only wants the messages of a Claude Managed Agents session written out as text has to override it. The override is a format flag added to the list command: `--format auto`.